"Serve it to other people" is the final group of lessons in the Claude Academy course "Build an MCP server". It contains four lessons, in this order:

1. Give your MCP server a URL
2. Choose a sign-in option for your MCP server
3. Pass data from one MCP tool to another
4. Keep long-running MCP tools from timing out

The course quiz comes directly after the fourth of these lessons.